**Service account activity types (Claude Compliance API)**

The feed at `GET /v1/compliance/activities` uses six activity types for service accounts:

- `platform_service_account_created`: a service account was created.
- `platform_service_account_updated`: a service account was updated.
- `platform_service_account_archived`: a service account was archived.
- `platform_service_account_workspace_member_added`: it was added as a member of a workspace.
- `platform_service_account_workspace_member_removed`: it was removed from a workspace.
- `platform_service_account_workspace_member_updated`: its workspace membership role was updated.

The first three concern the account itself, and the last three concern its workspace membership.